Separation of traffic covered by Enterprise Frontier Safeguards (EFS) from everything else follows project lines on Google Cloud and workspace lines on Claude Platform. A company that offers EFS to its end customers through Claude Models on Google Cloud (Google managed), where the feature is in beta (Google Cloud says Preview), therefore relies on its Google Cloud project for that split. Its Anthropic organization still supplies one workspace value during onboarding: each new end customer's user profile is created with the default workspace's ID, sent as `workspace_id`.